**Finding out why an action was denied or blocked (Claude Agent SDK, TypeScript)**

To learn that the auto-mode safety classifier blocked an agent, a consumer of the Claude Agent SDK for TypeScript reads `workflow_agent` progress events, which gained a `blocked` field in release 0.3.199. Matching the cause of a permission denial in code became possible earlier, in release 0.3.178, when permission-denied advisory messages started to carry typed reasons. Those reasons are `safetyCheck` and `asyncAgent`.